"Send to" is the Claude Whiteboards option for continuing work on a board in another tool. It can send a board to Lucid, Miro, and Zoho Vani, and more destinations are being added over time. Claude Whiteboards is a beta feature that provides a shared board where Claude organizes your ideas into diagrams, flows, and groups.